The shipment-tracking agent that a logistics developer built in the browser finally answers the way he wants. Now the dispatch web app has to use it, and he assumes he must retype the system prompt and tool list into the application.

Claude Managed Agents (beta) lets him refer to the agent that already exists. Moving from the Claude Console to a code base takes two steps. First, he copies two values from Console: the agent ID and the environment ID. Second, he references both in his code when creating sessions. With the Python SDK, the IDs go into the session call:

```python
session = client.beta.sessions.create(
    agent="agent_01J8XkN5uT3vHpLqRfWdY2",
    environment_id="env_01K2mPsT7hNwR4jXuLvCqD8",
    title="My first session",
)
```

The IDs above are examples, and he replaces them with the ones he copied for the tracking agent.